The cold-start-interview skill in the employment-legal plugin, from Anthropic's claude-for-legal repository, tells Claude to offer standalone write-ups when the user had no documents to upload. If no jurisdiction list was shared, Claude offers a jurisdiction table holding the same footprint data in a format that is easier to maintain, share and edit as the company grows. If no termination checklist or severance template was shared, it offers a termination-review checklist and a high-risk-flag memo, formatted so that HR partners can read them "without a legal decoder."